Forty engineers at Lena's company want to use the same outside agent tool and have the Claude charges go to the company account. As IT operations manager, she needs to know whether each person has to set this up and who is allowed to say yes.

With linked billing on the Claude Platform (beta), the link is made once for the whole customer organization. A Console user with an Owner, Admin or Billing role approves it. If Lena holds one of those three roles she can approve the link herself; otherwise a colleague who does must approve it. Anthropic notes that this works the same for individual developers and large teams. Approval is per platform: customers approve each linked platform, so a second tool would need its own approval.